**Q: I've always started my TypeScript MCP servers with `server.connect(new StdioServerTransport())`. It compiles without complaint, so is there any reason to change?**

Yes: which clients the server can talk to. Wiring a Model Context Protocol server by hand with `server.connect(new StdioServerTransport())` still compiles with the TypeScript SDK, but a server started that way serves only 2025-era clients, the ones that open with the `initialize` handshake. To serve clients on the 2026-07-28 protocol revision too, switch to `serveStdio`, which handles both kinds. It takes a factory function, here `buildServer`, that returns a new `McpServer` on every call:

```typescript
serveStdio(buildServer, {
  onerror: (error) => {
    console.error("Weather MCP Server error:", error);
  },
});
```